`--proxy-authorization-command` on a Claude Code self-hosted runner is debugged by hand: run the command yourself on the runner's host and confirm that it prints the whole header value on stdout. The flag supplies authorization for an authenticating egress proxy. A different failure shows up at startup, when the runner exits with `could not start the proxy-authorization listener`, which means it couldn't open its loopback listener. Runners execute cloud sessions inside your network as part of self-hosted environments, a public beta on Team and Enterprise plans.